A Slack channel can already be set up for Claude Tag in three ways: it was set up in claude.ai, Claude's first use in it set it up, or a previous API request did. In each of those cases, asking the Claude API to set the channel up again gives back the channel that exists, so sending the call twice is allowed. Otherwise the channel is set up and returned with its identifier. The beta endpoint that works this way is Set Up Slack Channel, POST `/v1/organizations/claude_tag/slack_channels`.